**`BetaManagedAgentsAgentToolEvaluation`**

`BetaManagedAgentsAgentToolEvaluation` is a union type in the beta Claude Managed Agents API that names the resolved `permission_policy` behind an event's `evaluated_permission`. Its variants are AlwaysAllow, AlwaysAsk and Auto. When the policy is auto, the value carries the judgement as well. Clients must tolerate unknown variants, since this is an open union.

```
BetaManagedAgentsAgentToolEvaluation =
  BetaManagedAgentsAgentToolEvaluationAlwaysAllow
  or BetaManagedAgentsAgentToolEvaluationAlwaysAsk
  or BetaManagedAgentsAgentToolEvaluationAuto
```